**Preflight fails on network policy enforcement even though my policies are in place. What did I do wrong?**

Possibly nothing. In this version of `cma-dispatcher`, the dispatcher that runs CMA sessions in Kubernetes sandbox pods, the network policy enforcement check is not implemented. It fails with a message saying so unless `-skip-network-probe` turns the failure into a warning.

The flag does not test anything, so you have to verify the isolation by hand. Confirm that a sandbox pod:

- cannot reach another sandbox pod,
- cannot reach `169.254.169.254`,
- cannot reach the cluster's API server,
- can reach the dispatcher at the `-service-host` value.